**Worked example: starting a Managed Agents session in Java and printing its trace link**

A developer wants to launch a Claude Managed Agents run and open its trace in a browser. The work follows the usual order: the agent, which is reusable and versioned, is created first with `client.beta().agents().create(...)`, and a session that references it is started afterward with `client.beta().sessions().create(...)`.

For step one, the developer gives the agent its tools through `.addTool(...)` with a `BetaManagedAgentsAgentToolset20260401Params` object. That builder accepts `.defaultConfig(...)` for toolset defaults and a separate `.addConfig(...)` per individual tool. The create call returns `agent`, whose ID is stored for later sessions.

Step two uses that ID and an existing `environment`:

```java
var session = client.beta().sessions().create(SessionCreateParams.builder()
    .agent(agent.id())
    .environmentId(environment.id())
    .asyncTools(BetaManagedAgentsSessionAsyncToolsEnabledParams.builder().build())
    .title("Quickstart session")
    .build());

String workspace = "default";
System.out.println("Trace: https://platform.claude.com/workspaces/" + workspace
    + "/agents/sessions/" + session.id());
```

`SessionCreateParams` is imported from `com.anthropic.models.beta.sessions`, as is `BetaManagedAgentsSessionAsyncToolsEnabledParams`. Passing the latter, built with no fields, to `.asyncTools(...)` turns async tools on when the session is created. The environment and title are set by `.environmentId(...)` and `.title(...)`.

The link depends on two values. One is the session ID, read with `session.id()`. The other is the workspace segment. This developer's API key belongs to the Default workspace, so `default` is correct and the link begins `https://platform.claude.com/workspaces/default/agents/sessions/`. A colleague whose key belongs to a different workspace must assign that workspace's ID to the `workspace` variable.